Preserved thinking acts as a filter between an application's conversation history and the model. A thinking block holds Claude's reasoning from one turn. For Claude to build on that reasoning later, the application has to include the block in its next Claude API request. Preserved thinking, a Claude Platform feature on models such as Claude Opus 5.5 and Claude Sonnet 5.6, then determines which of the returned blocks the model is able to use.